**Q: We're on Claude Enterprise. Is there a way for our compliance team to look at what employees send to Claude and stop things that break policy?**

Yes, the feature for that is inference hooks. It is a Claude Enterprise feature that lets your compliance team inspect content and enforce policy on it before it reaches Claude. The scope is every prompt, every tool call response, and the text of uploaded files.

You host a server that holds your policy. Claude sends each prompt to that server, and the server replies allow or deny before Claude starts generating. One caveat matters for enforcement: if your server is unreachable, errors, or is too slow, the request proceeds unchecked by default, unless you change the "Failure handling" setting to block it.